The `user` message that follows a computer use turn (`computer_toolset_20260801`, Messages API) carries all of that turn's results. It holds one `tool_result` per `tool_use` block, matched by `tool_use_id` and echoing the block's `toolset_name`. A reply to a turn with a single click looks like this:

```json
{
  "role": "user",
  "content": [
    {
      "type": "tool_result",
      "tool_use_id": "toolu_01HqCF3nJ4Vzr8sTkPZ2wxYA",
      "toolset_name": "computer",
      "content": [{ "type": "text", "text": "OK" }]
    }
  ]
}
```

A result for a member tool (one desktop action) is rejected if it omits `"toolset_name": "computer"` or names a different toolset from its call.